Amara's lab has an MCP tool that processes 20 microscope scans at about two minutes each. After hearing that Claude Code waits five minutes by default for a server connected over HTTP, she assumed a 40-minute job was impossible and started running the scans by hand.

The five minutes is Claude Code's idle timeout, and it doesn't cap a tool's total running time. It limits how long a tool can go without sending a progress update, a short message about how much work is done. Each update sets the timer back to zero. If her tool reports after every scan, the timer restarts about every two minutes, and Claude Code keeps waiting until all 20 are finished.

This applies to Claude Code. The Claude app on the web and desktop limits a remote MCP tool call to four minutes in total.